**Q: A turn-scoped message from five turns ago has been cleared. It looks like dead weight. Delete it, or keep sending it?**

Keep sending it, in the same position and with the same wording. The Claude API validates replayed `thinking` blocks with a prefix check, which confirms that the conversation before each block is unchanged. Cleared turn-scoped messages and mid-conversation `role: "system"` messages are harmless to that check while they stay in place and are replayed verbatim. Their presence isn't a finding to report when you scan for causes of invalidated thinking. The safety depends on leaving them alone, so a cleanup pass that removes, moves or rewords one forfeits it.